Prompt text, response text, and `toolDetails` content can show up in Cowork's OpenTelemetry events (Team and Enterprise plans) with no device key set, because some older Claude Desktop versions on first-party deployments send them in that case. Current versions behave differently when the organization hasn't saved a **Content capture** selection: a session on the user's computer is metadata-only if `otlpContentCapture` is missing or `[]`. Listing categories in that key sends their content by default, and listing `userPrompts` brings model response text along.